`kubectl apply` and Kustomize are both ways to deploy the tunnel stack, the software that runs an MCP tunnel in Claude Enterprise. Either method requires the "your own server certificate" option. You create the certificate authority (CA), an Owner adds it in claude.ai, and you issue and renew the server certificate for the stack's proxy instead of leaving that to the setup component.